Token efficiency tends to drop, and performance sometimes does too, when a coding agent on Claude Opus 4.8 receives an ambiguous or underspecified request that is filled in over several user turns. Because Claude Opus 4.8 is more autonomous than its predecessors, the opposite pattern helps maximize performance. In a product with few user interactions, describe the task, intent, and relevant constraints clearly and accurately in the first human turn.